**Q: How do I kick someone out of one of our RBAC groups programmatically instead of clicking around?**

Use the Claude API's Remove RBAC Group Member endpoint, which takes a User out of an RBAC Group. Send a DELETE request with the group's ID and the user's ID in the path:

```
DELETE /v1/organizations/rbac_groups/{rbac_group_id}/members/{user_id}
```

Two conditions apply. The RBAC Groups API is offered to Claude Enterprise organizations only. The call also cannot change a group that an identity provider provisioned, meaning a group whose source type is `"scim"`, because the API cannot modify the membership of those groups.